A hobbyist developer builds a budget calculator with Claude as an artifact, a piece of content Claude makes that other people can open, and wants his running club friends to try it with their own spending.

That can work through Personal Finance, which links bank accounts to Claude via the Plaid network and is in beta on Pro, Max, and Ultra plans in the US. Artifacts can read the linked accounts of the person who opens them, on two conditions: that person has Personal Finance, and that person allows Plaid.

Before passing it around, he should look at what the calculator already contains. Any figures in an artifact, including saved ones, are shown to everyone who opens it. If his own monthly totals were saved during testing, his friends would see them.